`https://gateway.example.com/otlp` is a valid base address for a Claude OpenTelemetry destination: it uses HTTPS, names a host rather than an IP address, and carries a path prefix, which is permitted. Don't type `/v1/traces` at the end, because the Claude API adds it. This base address goes in the **OTLP endpoint URL** field, and the API uses it unless a **Traces endpoint URL** is set.